The composition pattern in Anthropic's guide "Building effective AI agents" is a modular approach in which agents are assembled from centrally defined prompts and reusable tools. A system that follows it might have one module for web search, another for database queries and a third for email composition. It might also hold prompt templates for different roles or for different reasoning styles, such as analytical, creative and technical. With these in place, developers can quickly define the agents they need during development and select predefined resources as required.